`result.type` and `result.message.stop_reason` are the two fields that the Anthropic Python SDK code inspects to spot a refusal in Claude Message Batch results. Each entry's `result` counts as refused by a safety classifier when the type is `"succeeded"` and the stop reason is `"refusal"`. Here `client` is `anthropic.Anthropic()` and `batch_id` identifies an ended batch.

```python
for entry in client.messages.batches.results(batch_id):
    result = entry.result
    if result.type == "succeeded" and result.message.stop_reason == "refusal":
        print(entry.custom_id)
```